**Q: If I change how the commander agent behaves in Ship Your First Managed Agent, it keeps its ID and just gets a new version, right?**

Right. An optional step in Part 1 of Anthropic's workshop shows exactly this. You give Claude Code this prompt to alter the commander, the agent you brought online:

```
make the commander end every answer with a one-line status for an exec
```

The agent ID stays the same, and the change is published as version 2 of that agent on Claude Managed Agents. To see the new behaviour, the workshop has you start a new session and ask your question again.